How does a request state that a tool takes an object whose `city` value is a string and must be present? That shape is written in the tool's `input_schema`. Next to it, `description` explains what the tool does and `name` identifies it. The resulting object is a tool definition, and the Claude Messages API reads it from the request's `tools` array.

```json
"tools": [
  {
    "name": "get_weather",
    "description": "Get the weather forecast for a city.",
    "input_schema": {
      "type": "object",
      "properties": { "city": { "type": "string" } },
      "required": ["city"]
    }
  }
]
```